**My `tools/list` output shows the `ui://` address twice on one tool. I only set it once. Did I register something wrong?**

Nothing is wrong. The duplicate comes from `registerAppTool`, a server helper in the MCP Apps SDK (the JavaScript package `@modelcontextprotocol/ext-apps`; the quickstart was verified with version 1.7.5) that wraps `registerTool` and fills in UI metadata. You supply the URI once in the tool's configuration:

```js
_meta: { ui: { resourceUri: DICE_UI } },
```

Here `DICE_UI` is `'ui://quickstart/dice'`. The helper puts that URI at `_meta.ui.resourceUri` and also writes it under the legacy flat key `ui/resourceUri`. The `roll_dice` entry in `tools/list` therefore ends like this:

```text
"_meta":{"ui":{"resourceUri":"ui://quickstart/dice"},"ui/resourceUri":"ui://quickstart/dice"}
```

Both keys name the same resource.